An engineer has set up an issue-labeling agent on self-hosted Claude Managed Agents and wants proof that the sandbox never holds the real GitHub token, yet can still call GitHub.

A two-command test checks the egress gateway, the proxy that replaces a placeholder with the real secret. Suppose the environment variable credential is named `GITHUB_TOKEN` and lists `api.github.com`. Start a session with the vault that holds the credential, and ask the agent to run:

```bash
printenv GITHUB_TOKEN
curl -sS -H "Authorization: Bearer $GITHUB_TOKEN" https://api.github.com/user
```

The `printenv` output should begin with `cma_ph_`, which shows that the variable holds a placeholder. The `curl` output should be the profile of the GitHub account that owns the token. That result shows that the gateway substituted the real token in the `Authorization` header on the way out.